Claude Science account setup involves the same SSO (single sign-on) and SCIM (user provisioning) work as any other Claude surface, plus one extra step. An admin must enable Claude Science before any user in the organization can download it or sign in. Anthropic's adoption roadmap places this account work in the foundation phase, the first of its three rollout phases.